**Decision record: storage and encryption for our EFS workspaces**

**Context.** We are adopting Enterprise Frontier Safeguards (EFS), in beta on Claude Platform, for an internal code-review assistant. EFS works with two cloud resources, a storage bucket and an encryption key. An Organization Admin adds both on the Data retention page of the Claude Console, with **Organization** selected at the top of the page.

**Decision 1: provide a bucket.** No alternative exists, since EFS requires a bucket that we own. Customer-owned storage can be set up on Amazon S3 or on Google Cloud Storage, and each provider has separate setup steps. We chose Amazon S3 because our other infrastructure runs on AWS. The task counts as done only when **Test setup** passes, because no workspace can use the bucket before then.

**Decision 2: create the bucket for this organization alone.** As soon as a workspace uses the bucket, it is tied to the organization, and we have to treat that tie as permanent. We won't count on reusing it elsewhere.

**Decision 3: start without our own key.** A key is optional, and a workspace that has none uses an Anthropic-managed key. Adopting a customer-managed key would mean:

1. Creating it in our own key management service.
2. Registering it with Anthropic under **Encryption keys**.
3. Selecting it under **Encryption key** for the workspace.

**Why we deferred the key.** Attaching a key can't be undone, and it turns off some features. Nobody has yet reviewed the limitations of customer-managed keys against the features the assistant uses, and that review has to happen before anyone saves a key selection.